**Can I just retry until the compaction summary succeeds?**

*My plan for null summaries on Claude message threads is a retry loop. The second try should go through, right?*

There is no such guarantee. With threshold compaction (the beta `compact_20260112` edit), resending the request triggers a fresh summary call, and that call can fail just as the first did. A request that includes `tools` is one example where this can happen. Look at `stop_reason` before retrying. A value of `"refusal"` means safeguards blocked the summary, and an identical request might be refused a second time. In that situation, prefer one of the alternatives: write the summary yourself, or send the full conversation without `thread`. If an async tool call is still running, skip the self-written summary and go without `thread`.